**If I change the model in Claude Code's agent view before starting background sessions, does that end up in my settings file?**

No. In agent view, the research-preview screen opened with `claude agents`, you can type `/model`, `/effort`, or `/fast` in the dispatch input (the box where you describe new tasks) and press `Enter`. Sessions you dispatch afterward start with the model, effort level, or fast mode setting you chose. That choice belongs to the agent view window where you made it, and nothing is saved to a settings file.

Check your version if a command doesn't work: `/effort` and `/fast` require Claude Code v2.1.299 or later, and so does `/model` typed with nothing after it. Running `/model` inside an attached session behaves differently and can save a default.